**Worked example: joining a session with the Zoom Video SDK for Linux**

The quick start in the Zoom plugin's `video-sdk/linux` skill (anthropics/knowledge-work-plugins) joins a session from C++ in four steps. It opens with three headers and a namespace macro:

```cpp
#include "zoom_video_sdk_api.h"
#include "zoom_video_sdk_interface.h"
#include "zoom_video_sdk_delegate_interface.h"

USING_ZOOM_VIDEO_SDK_NAMESPACE
```

Step one creates the SDK object:

```cpp
IZoomVideoSDK* sdk = CreateZoomVideoSDKObj();
```

Initialization is the second step. A `ZoomVideoSDKInitParams` receives the domain `https://zoom.us`, turns logging on and names a log file prefix. All three raw data memory modes, for video, share and audio, are set to heap mode:

```cpp
ZoomVideoSDKInitParams init_params;
init_params.domain = "https://zoom.us";
init_params.enableLog = true;
init_params.logFilePrefix = "bot";
init_params.videoRawDataMemoryMode = ZoomVideoSDKRawDataMemoryModeHeap;
init_params.shareRawDataMemoryMode = ZoomVideoSDKRawDataMemoryModeHeap;
init_params.audioRawDataMemoryMode = ZoomVideoSDKRawDataMemoryModeHeap;

sdk->initialize(init_params);
```

Third, the program registers its delegate as a listener, before any session is joined:

```cpp
sdk->addListener(myDelegate);
```

The last step fills a `ZoomVideoSDKSessionContext` and passes it to `joinSession`:

```cpp
ZoomVideoSDKSessionContext ctx;
ctx.sessionName = "my-session";
ctx.userName = "Linux Bot";
ctx.token = "jwt-token";
ctx.audioOption.connect = true;
ctx.audioOption.mute = false;
ctx.videoOption.localVideoOn = false;

// For headless: Virtual audio speaker
ctx.virtualAudioSpeaker = new VirtualSpeaker();

IZoomVideoSDKSession* session = sdk->joinSession(ctx);
```

Here the context names the session "my-session" and the participant "Linux Bot", and `token` holds a JWT, shown as the placeholder "jwt-token". Audio is connected and unmuted, while local video stays off. The `virtualAudioSpeaker` assignment is for headless use, where the program runs without a display, and it points to a virtual audio speaker object. The call to `joinSession` returns an `IZoomVideoSDKSession*`.